**Which import gives me `approved_by_user`?**

*Newcomer to Claude Managed Agents. I saw `approved_by_user` in a Python snippet for custom tools that need approval, and I can't find it in the `anthropic` package.*

You write it yourself. It receives the tool's name and input and returns the decision. When an `agent.custom_tool_use` event has `evaluated_permission` equal to `"ask"`, get that decision, report it, and run the tool only on approval:

```python
approved = approved_by_user(event.name, event.input)
client.beta.sessions.events.send(
    session.id,
    events=[{
        "type": "user.tool_confirmation",
        "tool_use_id": event.id,
        "result": "allow" if approved else "deny",
    }],
)
if approved:
    client.beta.sessions.events.send(
        session.id,
        events=[{
            "type": "user.custom_tool_result",
            "custom_tool_use_id": event.id,
            "content": [{"type": "text", "text": call_tool(event.name, event.input)}],
        }],
    )
```

`call_tool` is also yours. When nobody is watching the run, answer `deny`, and never allow every paused call. This simple pattern has a gap: if an interrupt closes the call while someone is approving it, the tool still runs.